Panther uses Claude predominantly for agentic tasks, focusing on the interactive analysis, correlation and resolution of security alerts. In Anthropic's case study, founder Jack Naglieri said: "Claude is especially great at reasoning when several data points are presented that provide context for why a behavior is happening and who is involved." The model that Naglieri named for Panther's more sophisticated analysis was Claude 3.5 Sonnet.